A nurse educator uses Claude to talk through case summaries aloud, look things up, and produce handouts. She asks which of these habits can involve protected health information (PHI), now that her hospital's Claude Enterprise organization has the unified HIPAA configuration.

The Business Associate Agreement (BAA) covers chat, including voice, web search, and Research, when HIPAA is enabled. Chat needs a BAA accepted after December 2, 2025. Classic projects are covered when used in chat. For artifacts, only legacy artifacts created in a chat are covered, and new artifacts aren't.

Her handouts depend on file creation and code execution, which are covered when an Owner has them on. Network access and external websites aren't covered. She can therefore work with PHI in chat, classic projects, and generated files on those conditions, and must keep it out of new artifacts, network access, and external websites.